Opening a link to a legal source, pulling up its full text, and examining a case's citation relationships and any available status information are all things a researcher can do in Claude after finding an authority. These abilities let the user look at the underlying U.S. legal material directly. They come from Paxton's connector in the Claude marketplace, which is called Paxton Legal Research.